**Q: After routing Web Fetch through our MCP server's `fetch_page` tool, do I need to rewrite our approval policies and hooks under the new tool name?**

Leave them under `WebFetch`. In Claude Desktop on third-party (3P), when `replacesBuiltinTools` routes Web Fetch through your MCP server, these controls still apply: a `WebFetch` entry in `builtinToolPolicy`, each user's setting for Web Fetch, and Claude Code permission rules and hooks for `WebFetch`. Claude Code runs no hook under your tool's name, so a hook moved to `fetch_page` wouldn't run.

The `toolPolicy` in the server's entry also affects Web Fetch. Setting your tool to `"ask"` makes Web Fetch ask, and `"blocked"` turns Web Fetch off. If a deny or ask rule names a site, your tool must return the page's final address as `destination_url` in its structured content, or every fetch fails.